**Why a filled-in host list limits nothing in the browser**

Mei-Ling, a platform engineer, wrote every entry of `allowedEgressHosts` as an object rather than a plain string. During a test of Claude Desktop on third-party (3P), Claude opened a news site in the built-in browser. She had expected the list to permit no browsing at all.

Object entries in `allowedEgressHosts` don't count for the built-in browser. If every entry is an object, the list doesn't limit the browser. To make such a list allow no site, Mei-Ling keeps her objects and also adds the string entry `"none.invalid"`.

One more step applies if `builtinBrowserDefaultDomainPolicy` is `block`, the policy under which Claude opens only allowed sites. In Claude Desktop 20.12914.0 or later, `"none.invalid"` doesn't close the sites in `builtinBrowserAllowedDomains`, so she must also empty that list.